**Q: I heard Bun's move to Rust passed its whole test suite before merge but still had bugs afterward. True?**

That's accurate. Jarred Sumner, co-founder of Bun and Member of Technical Staff at Anthropic, used Claude Code to migrate Bun from Zig to Rust. According to Anthropic's July 16, 2026 article on code migrations, a million lines of code were produced in less than two weeks, and 100% of Bun's existing test suite passed in CI (continuous integration) before the merge. After the merge, nineteen regressions surfaced, and the article reports that all of them have been fixed. The Rust port was shipped inside Claude Code in June.